`claude_tag_user_id` identifies the member that Claude Tag (Claude in Slack) usage is attributed to in `GET /v1/organizations/analytics/usage_report`, the legacy Claude API usage report for Claude Enterprise organizations (scope `read:analytics`). It is a Slack user ID such as `U0123ABCDEF`, not a claude.ai user ID. The field is null for usage that is not Claude Tag and for Claude Tag usage with no single user, for example `monitoring`, and `proactive` usage Claude initiated. Per-user rows can therefore sum to less than the Claude Tag total. It cannot be combined with `group_by[]=rbac_group_id` or the `rbac_group_ids[]` filter.